Order matters when PHP code rejoins a Claude Managed Agents session that is still running. A session stream delivers only events that occur after it opens, and it holds them in a buffer while open. The sequence is therefore to open the stream, read the history into a set of seen IDs, and then consume live events. Opening is done with `streamStream()` in the Claude PHP SDK's `beta` namespace, using a streaming Guzzle client as transporter; other calls keep the default client.

```php
$streamingClient = new GuzzleHttp\Client(['stream' => true]);
$stream = $client->beta->sessions->events->streamStream(
    $session->id,
    requestOptions: ['transporter' => $streamingClient],
);

$seenEventIds = [];
foreach ($client->beta->sessions->events->list($session->id)->pagingEachItem() as $event) {
    $seenEventIds[$event->id] = true;
}
```